Two appends, assistant first and user second, close out a task whose estimated token usage has hit its budget. The first stores the content of the paused Claude Messages API response, which holds the `compaction` summary block. The second asks the model to stop and report where things stand. The estimate is the number of compactions times the trigger threshold, and the pause comes from `pause_after_compaction` in threshold compaction (beta `compact-2026-01-12`). Once over budget, Python SDK code runs:

```python
messages.append({"role": "assistant", "content": response.content})
messages.append(
    {
        "role": "user",
        "content": "Please wrap up your current work and summarize the final state.",
    }
)
```